**Centrally issued gateway tokens and API keys in Claude for M365**

A gateway token or API key that an administrator issues centrally for Claude for M365 is distributed to every user's device. It should therefore be handled like any other shared secret. Deployments that sign in to a cloud provider work differently: there, the credential is obtained on the user's device and is used from that same device.